`file.upload.document_count` counts the documents among the files attached to a Claude for M365 turn, and it appears on the `agent.query` root span that the Office add-in sends to a custom OpenTelemetry collector. A file counts as a document if its MIME type is `application/pdf`, `application/json`, `application/xml`, any `text/*` type, or any type that contains `document`, `spreadsheet`, or `presentation`, such as those of .docx, .xlsx, and .pptx files. Types such as `application/msword` or `application/vnd.ms-excel` are not included and count under `file.upload.other_count`.